The Claude for commerce plugin for Claude Code provides four commands, which together cover the path from nothing to a tested shopping or merchant agent:

```
/scaffold-commerce-agent
/add-commerce-flow
/author-commerce-evals
/review-commerce-agent
```

The first scaffolds an agent after interviewing you about your stack, and the second adds a single flow to an existing one. The third builds an eval suite, while the fourth compares an agent you already run with the blueprint's reference implementation and converts the parts you pick.